**`group.actor` precedence in Get Cost By Dimension**

`group.actor` names the identity to which a row's usage is attributed in the Claude API's beta endpoint `GET /v1/organizations/analytics/cost`. The endpoint resolves it through a fixed order:

1. The user, if one is attributed.
2. Otherwise, the service account.
3. Otherwise, the federated (cloud-platform) identity.
4. Otherwise, the API key.

The field is filled in only when the request includes `actor` in `group_by[]`.